Halfway through a hotel-rate monitor, a Python developer has started writing his own dataclasses to describe the arguments that `claude-sonnet-5-6` sends for each browser action. He expects to receive raw dictionaries and validate them himself.

Those classes duplicate what the SDK ships. In the browser toolset of the Claude Python and TypeScript SDKs (beta), a custom driver subclasses `BetaAbstractBrowserToolset20260801`, and each browser action it overrides is called a member. Every member is handed two things: the call context, and the member's input as a typed object, for example `BetaBrowserNavigateInput` for `navigate`. He can delete his dataclasses and import the real types.

Python:

```python
from anthropic.types.beta import BetaBrowserNavigateInput
```

The TypeScript equivalent lives in a different module:

```typescript
import type { BetaBrowserNavigateInput } from "@anthropic-ai/sdk/resources/beta";
```